How an investment firm tests and controls a frontier AI model was the subject of an interview that Anthropic published on September 17, 2026. The model was Claude Fable 5, and the speaker was Chief AI Officer Charlie Flanagan. His employer, a global multi-strategy firm with about 2,000 investment professionals and staff and about $38 billion under management, is Balyasny Asset Management, abbreviated BAM.